**Why 25 fallback attempts can register as 50 requests**

If 25 server-side fallback attempts on one Claude model are each refused at fast speed and then run at standard speed, they use up 50 requests. Each attempt of that kind is counted as two. Server-side fallback is the Claude API's built-in retry of refused requests on other models, and the quota affected by this doubling is the attempted model's requests-per-minute limit.